A developer on a sales-analytics platform is writing one handler for every approval change across the company's clients. Most clients use Enterprise Frontier Safeguards (EFS) through the platform's Claude integration, but a few get zero data retention (ZDR) instead. His draft treats both groups identically.

The handler needs a branch. For an EFS customer, a `programs.efs.status` of `rejected` on the user profile means moving the customer's traffic off EFS. An `inactive` feature that the platform relies on means asking the Anthropic account team, provided the platform didn't remove the eligibility mark.

Those two responses don't apply to a customer who gets ZDR instead of EFS. For that customer, the platform follows Anthropic's rules for stopping ZDR in place of both. He routes `rejected` and `inactive` results for ZDR clients to that procedure.